**Matching the credential to the destination and the tool**

Where a request goes, and what sends it, decides the credential in Linked billing's sample code (beta, Claude API). A call to `auth.claude.com` presents a client assertion, which is a JWT. A cURL call to the Claude API uses the access token of the developer's operator service account, read from `ANTHROPIC_AUTH_TOKEN`. SDK and CLI calls rely on that account's federation settings in environment variables, among them `ANTHROPIC_IDENTITY_TOKEN_FILE` for the federation JWT's file. In all cases, swap in the client ID and redirect URI from the app's Claude Console page.